**We run an executor model with the advisor tool plus a handful of our own functions. Will a Claude token count cover that whole setup?**

It covers part of it. Claude's token counting endpoint supports exactly two kinds of tools: client tools, such as the functions you define yourself, and the advisor tool. Your request therefore goes through. Adding any other server tool, for example web search or code execution, makes the counting request return an error.

The limit to know about is scope. When the advisor tool is present, the `input_tokens` value from `messages/count_tokens` covers only the executor's first sampling call. Anything after that first call is outside the number, so don't read it as the total for the full exchange.